# Frontmatter and Body Compared in a Claude Code Plugin Agent

The agent-development skill in Anthropic's plugin-dev toolkit describes an agent file in two parts, YAML frontmatter and a Markdown body. They differ in role, in form and in how they treat trigger scenarios.

**Role.** The frontmatter holds settings, with `name`, `description`, `model` and `color` required and `tools` optional. The body becomes the system prompt that defines the agent's behavior.

**Form.** Frontmatter fields follow set formats. The `name`, for instance, serves for namespacing and invocation and is limited to lowercase letters, numbers and hyphens. It needs between 3 and 50 characters, with an alphanumeric character at each end. The body is prose in the second person that addresses the agent directly, and the skill supplies a standard template for it, shortened here to one item per section:

```markdown
You are [role] specializing in [domain].

**Your Core Responsibilities:**
1. [Primary responsibility]

**Analysis Process:**
1. [Step one]

**Quality Standards:**
- [Standard 1]

**Output Format:**
Provide results in this format:
- [What to include]

**Edge Cases:**
Handle these situations:
- [Edge case 1]: [How to handle]
```

**Trigger scenarios.** Both parts deal with the situations in which the agent should run, at different depths. The `description` field in the frontmatter gives only a short summary and points to the body. The body carries the detail under a heading named "When to invoke". That section lists two to four representative scenarios as prose bullets. Each bullet starts with the scenario's name in bold, then describes what the situation looks like and what the agent should do.